Claire, a solutions engineer at a document-analysis vendor, sees that Anthropic accepted her customer into an enterprise program. She is about to tell the customer that every option is now switched on.

She should check further. In the Claude API's beta user profiles, `programs.efs.status` on a `BetaUserProfile` is Anthropic's decision on the entity for Enterprise Frontier Safeguards. It is `pending` while the decision is awaited, `active` once Anthropic has approved the entity, and `rejected` once Anthropic has declined it or removed it from the program.

An `active` status does not mean that any one feature is approved. For customer-owned storage, Claire reads the `storage` entry in `programs.efs.features`, and for customer-managed encryption keys she reads `cmek`. She needs a retrieved profile, because lists show `efs` as `null`, and `programs` is absent under `user-profiles-2026-09-04` and earlier beta headers.